**Connectors and Skills in Claude for Word**

Claude for Word, the Microsoft Word add-in generally available on Pro, Max, Team, and Enterprise plans, supports both connectors and Skills. The two serve separate purposes. Connectors pull external context into the document that the user is working on. Skills are reusable task recipes that Claude applies to the work.